The Claude Code Discord plugin exposes five tools to the assistant: `reply`, `react`, `edit_message`, `fetch_messages` and `download_attachment`. The typing indicator is not among them because it is automatic. An inbound message triggers it, and Discord shows "botname is typing…" while the assistant works on a response.